**Visual prompting**

Visual prompting means placing the prompt inside the image that is sent to Claude. In the Claude Cookbook's vision best-practices notebook (May 8, 2024), which calls `claude-opus-5-5` with the Anthropic Python SDK, a picture of a circle had a question written on it and was sent with no text block. Claude answered that question, giving an area of 144π square units for a radius of 12.

```python
import base64

with open("../images/best_practices/labeled_circle.png", "rb") as f:
    data = base64.b64encode(f.read()).decode("utf-8")

message_list = [
    {
        "role": "user",
        "content": [
            {
                "type": "image",
                "source": {"type": "base64", "media_type": "image/png", "data": data},
            },
        ],
    }
]
```